**Value types in `otlpResourceAttributes`**

`otlpResourceAttributes` adds attributes to the OpenTelemetry export of Claude Desktop on third-party (3P). In Claude Desktop 20.10192.0 or later, a value in it can also be a number, `true`, or `false` written without quotes:

```json
{"cost.center": 4711}
```

Before Claude Desktop 20.10192.0, a single value of this kind makes the app ignore all of the attributes. Keep the quotes around any ID whose digits must arrive unchanged, such as an ID with leading zeros or with more than 15 digits.